**SEP-1613 and backward compatibility**

SEP-1613 (created 2025-10-06) describes its choice of JSON Schema 2020-12 as the Model Context Protocol (MCP) default as technically a clarification and not a breaking change. Existing schemas that have no `$schema` field default to 2020-12, and servers can add an explicit `$schema` during the transition. Basic schemas built from `type`, `properties` and `required` work across versions. The exception is schemas that assumed draft-07 by default, which may need migration.